`mkdir -p claude-quickstart/src/main/java` creates the project directory for the Claude API Java quickstart with a Java source directory nested inside it. The full command also moves the shell into the project:

```bash
mkdir -p claude-quickstart/src/main/java && cd claude-quickstart
```

A build file comes next. After that, the program that uses the Anthropic Java SDK is saved as `QuickStart.java` in the Java source directory, which is usually `src/main/java/`. Gradle projects name that program in the `application` block of `build.gradle.kts`, where `mainClass` is set to `"QuickStart"`.